An Anthropic-managed service account, with an ID of the form `svac_...`, can appear as the attributed identity in the Usage and Cost Analytics API (beta). It receives the token usage of some Claude Managed Agents sessions, and `api_key_id` is `null` for that usage. The account is absent from the list of service accounts that an organization creates for itself.